Checking an EVM wallet's TRES Finance records against DeBank takes two kinds of data: plain token balances and the tokens held in DeFi positions. LP, staking and lending positions, with underlying token amounts, come from `https://pro-openapi.debank.com/v1/user/all_complex_protocol_list`. Balances across all chains, with no `chain_id` needed, come from `https://pro-openapi.debank.com/v1/user/all_token_list`. Both calls are made through bash for every EVM wallet by tres-asset-balance-validation, a skill in the TRES Finance plugin for Claude Code.